Detaching a Claude Tag Bundle (a named set of access for Claude in Slack) takes two IDs: the Bundle's and that of the attachment. The second one comes back in the response to the attach request and has the prefix `btgt_`. The Claude Tag API, in beta for Claude Enterprise organizations, calls this response object the Bundle target. For a channel it has four fields, `type`, `id`, `slack_channel_id` and `created_at`:

```json
{
  "type": "slack_channel",
  "id": "btgt_011CZkZpBv9yQd6wKhAr8MnU1CZkZwPd5fSj8tMxUr3ZcH",
  "slack_channel_id": "slch_011CZkZmRt4vNq8sHbYw2KdX",
  "created_at": "2026-10-19T16:21:44Z"
}
```